Knowing what shape the questions may take is a separate matter from knowing which subjects they cover. A forecast of question style estimates the likely mix of issue-spotters, short answers and policy questions; says whether fact patterns tend to be fact-heavy, sparse or mixed; and describes the call of the question as one broad call, multiple specific calls or bullet sub-parts. Those three items make up the question-style part of the template in `exam-forecast`, a law-student plugin skill in Anthropic's claude-for-legal GitHub repository.